**Can both tiers of a translation service continue long jobs?**

A subtitle-translation service sends short clips to `claude-haiku-5-5` and feature films to `claude-opus-4-8`. Long films sometimes stop before the end, and the developer wonders whether both routes can pick up an unfinished turn.

Both can use Resumable Messages, the beta Claude API feature (header `resumption-2026-10-08`) that lets a paused turn resume with a token. The supported models are:

- Fable: `claude-fable-5-2`, `claude-fable-5-1`, `claude-fable-5`
- Mythos: `claude-mythos-5-2`, `claude-mythos-5-1`, `claude-mythos-5`
- Opus: `claude-opus-5-6`, `claude-opus-5-5`, `claude-opus-5`, `claude-opus-4-8`
- Sonnet: `claude-sonnet-5-6`, `claude-sonnet-5-5`, `claude-sonnet-5`
- Haiku: `claude-haiku-5-5`

That makes 14 model IDs. `claude-haiku-5-5` is the only Haiku model among them, and `claude-opus-4-8` is the only one with a version 4 number, so the developer should compare any future routing change against these exact IDs.